**Does strict mode force every field to be required? And can it handle dates or a fixed set of numbers?**

Optional fields are allowed, and both constraints work. In Claude API strict tool use (`strict: true`, which holds inputs to the tool's `input_schema`), a date is written as a string with `"format": "date"`, and `enum` limits an integer to listed values. Any property omitted from `required` stays optional. This Python SDK tool definition shows all three:

```python
{
    "name": "search_hotels",
    "strict": True,
    "input_schema": {
        "type": "object",
        "properties": {
            "city": {"type": "string"},
            "check_in": {"type": "string", "format": "date"},
            "guests": {"type": "integer", "enum": [1, 2, 3, 4]},
        },
        "required": ["city", "check_in"],
        "additionalProperties": False,
    },
}
```

Here `check_in` is a date, and `guests` may be absent but accepts only 1, 2, 3 or 4 when present.